ad-copy-variant-studio is one of the skills in OpenAI Ads Optimizer by Automations.app, a Claude plugin for ChatGPT Ads. It drafts clear variants of ad headlines and descriptions. The drafts rest on claims about the product and the landing page, and those claims come from the user. The plugin is independent and not endorsed by OpenAI.